Before creating any files, Claude needs to know which parts of the productivity system are already in place. A task list, a working memory file, a deep memory directory and a visual interface make up that system, stored respectively as `TASKS.md`, `CLAUDE.md`, `memory/` and `dashboard.html`. Checking the working directory for these four is step one, titled "Check What Exists," of the `start` skill in Anthropic's productivity plugin from the anthropics/knowledge-work-plugins repository.